An MCP client with no skills support can connect to a server offering `skill://` URIs and will treat them like any other resource, because skill files really are standard MCP resources. In the reverse pairing, a server lacking skills support has no `skill://` resources to show, and clients already in use notice no change. These two behaviors make up the backward compatibility of the Skills Extension for the Model Context Protocol, proposed as SEP-2640 and created on 2026-04-23.